The state object in client-side fallback records which model answered in a conversation. Client-side fallback is the beta Claude Platform SDK middleware that retries a refused request on the fallback models a developer lists. The same state object has to accompany each request of the conversation. If it is missing, no record exists of the model that answered, and each new turn is sent to the first model again.